To put two Sonnet generations side by side on the same coding tasks, Anthropic counted both over 478 SWE-bench Pro problems. The older model, Claude Sonnet 5, was counted over that set from its August 2026 runs. The newer one ran on September 24, 2026, twice at `medium` effort and twice at its default, `high`, under a 16,384-token per-turn cap that truncated no attempt. That newer model is Claude Sonnet 5.5.